**Q: I found the sec-default folder among Claude Code's mods on GitHub. What happens if I load it myself with `--plugin-dir`?**

You get a plugin that can only pass events along. sec-default, the mod that keeps an organization's hooks, settings and policy out of reach of user-installed plugins, is a plugin folder like any other. Its one move that matters is `next.to`, which continues past the user tier where a person's plugins sit:

```
next.to(e, "append")
```

Claude Code refuses `next.to` outside a managed tier. Loaded with `--plugin-dir`, sec-default is therefore left with the pass, `next(e)`. The CLI normally seats it in the organization's prepend tier, for example on a machine with managed settings or a managed-mcp.json.